A security reviewer, Dmitri, is asked to assess his company's use of Claude for building spreadsheets. He has two questions: does the code run on company machines, and could data leave?

With code execution and file creation, Claude works in an isolated, sandboxed container, a controlled environment separate from the user's systems. The risk arises when network access is enabled. Through prompt injection or other attacks, Claude could theoretically be tricked into sending data to external servers.

Disabling network access reduces this risk, because code in the sandbox then can't send data out. On Team and Enterprise plans, owners do so by toggling **Allow network egress** off in **Organization settings > Capabilities**. Dmitri's report should note the exception: connectors and artifacts can still send data.